To benchmark how well different models operate a 3D modeling program by sight and mouse, an animation studio's developer needs the Fable, Mythos and Opus candidates for the test matrix.

The feature involved is the computer use tool on Claude Platform, which provides screenshots plus mouse and keyboard control. These models in the three families support it:

- Fable: `claude-fable-5-2`, `claude-fable-5-1`, `claude-fable-5`
- Mythos: `claude-mythos-5-2`, `claude-mythos-5-1`, `claude-mythos-5`
- Opus: `claude-opus-5-6`, `claude-opus-5-5`, `claude-opus-5`, `claude-opus-4-8`, `claude-opus-4-7`, `claude-opus-4-6`, `claude-opus-4-5-20251101`

Not every model takes every tool version, so the harness needs a version setting per row. Claude Opus 5.5 on the Claude API accepts only `computer_toolset_20260801` and returns a 400 error for earlier versions. Claude Opus 4.7, Claude Opus 4.6 and Claude Opus 4.5 work only with `computer_20251124`, which requires a beta header.